**Four questions about which token an agent uses**

These answers cover vaults in Claude Managed Agents, a beta feature that uses the `managed-agents-2026-04-01` header. A vault is the collection of credentials that belongs to one end user. An MCP credential inside it is keyed by `mcp_server_url`, the address of the server it unlocks.

*Where do I say which user's credentials an agent should use?*
You say it on the session. The vault reference is a per-session parameter named `vault_ids`, and it takes a list of vault IDs. In Python:

```python
session = client.beta.sessions.create(
    agent=agent.id,
    environment_id=environment.id,
    vault_ids=[vault.id],
    title="Alice's Slack digest",
)
```

Other SDKs spell the name their own way: `vaultIds` in Java, `vaultIDs` in PHP, `VaultIds` in C# and `VaultIDs` in Go.

*What happens if none of my vaults has a credential for the server?*
The platform still tries to connect, but without authentication. A server that requires authentication makes that attempt fail with an error. When an MCP connection fails this way, compare the server's URL with the `mcp_server_url` values stored in the vaults you passed.

*Two of my vaults have a credential for the same server. Which is used?*
The first vault that holds a match supplies the credential. A second vault with a match for that server does not override it.

*Do the threads of a multiagent session need their own vaults?*
No. The credentials in the session's vaults apply to every thread. An agent authenticates with them when its own definition declares the MCP server that the credential matches.